**Answers that point back to their sources, from Java**

Helen builds a research assistant for a museum archive, and curators want Claude's answers to show where a statement came from. Her Java service also needs a tidy way to shut the client down.

Anthropic Java SDK 0.1.0-alpha.10, released on 2025-01-29, added citations to the API surface. On the client side it added a `close` method, plus `_queryParams` and `_headers` methods.

The release was not a drop-in upgrade. It made a breaking change that gave union variants better method and variable names. A union is a value that takes one of several forms, and each form is a variant. Helen moves to 0.1.0-alpha.10, renames the variant method calls that no longer compile, adopts citations, and calls `close` on the client when her service finishes with it.